The AI Contribution Policy of the Model Context Protocol (MCP) project, which requires disclosure of AI assistance and prohibits certain AI uses, applies to all repositories in the `modelcontextprotocol` organization on GitHub (github.com/modelcontextprotocol). Its scope includes the specification, the SDKs, the reference servers and the tooling, so the rules are the same whichever of these repositories a person contributes to.